Fetching the content of a skill version on Claude Platform on AWS, with `GET /v1/skills/{id}/versions/{version}/content`, needs the same IAM action as reading the skill, listing its versions or reading one version. Every one of those reads falls under `aws-external-anthropic:GetSkill`. Browsing all skills with `GET /v1/skills` needs `ListSkills` instead. Adding a skill through `POST /v1/skills` takes `CreateSkill`, and `DELETE /v1/skills/{id}` takes `DeleteSkill`. These calls reach CloudTrail as Data events.